A relationship manager wants to walk into an estate meeting knowing what a business-owning couple actually earned and paid last year, and which brackets applied to them.

Step 3 of the estate-and-tax-brief skill, called the Prior-Year Tax Look-Back, supplies this in Anthropic's Claude for Financial Advisors plugin. Claude pulls two things from the estate platform, for example Wealth.com. The first is the look-back report of the filed year's actuals: filing status, AGI, taxable income, federal and state income tax, capital gains, dividends and deductions. The second is the year-specific tax constants, meaning the federal and state bracket tables for that year plus any other constant the report carries, such as a standard deduction or capital-gains breakpoints. Together they give the household's most recent filed tax year and the tax law that applies to it.